**`prefix_diff.py` or `drop_block_probe.py`: which do I reach for?**

They answer different questions in the Claude API preserved-thinking migration workflow, which targets models such as Claude Mythos 5.2 and Sonnet 5.5+ whose `thinking` blocks are checked against the conversation before them.

To learn what your harness changed, use `prefix_diff.py`. It diffs consecutive request bodies only in the parts the check compares and names the difference in the API's own vocabulary. Its `--scan` option greps a repository for the usual culprits.

To learn what the API actually did about it, use `drop_block_probe.py`. It replays a captured conversation with the controls turned on and records what was dropped and why, both per turn and per conversation. The per-conversation count is the one that shows whether a fix worked.